Six finished sections of an employee handbook are on screen when claude-opus-5-6 refuses the rest. The developer of this HR tool wants a second model to take over the same turn and wonders how to store its answer.

Resumable Messages (Claude API beta, header `resumption-2026-10-08`) allows this when `stop_details.resumption.type` is `available_on_other_model`. The retry, sent within 5 minutes with the token and an allowed model, must have `messages` end in all the complete blocks of the turn, including those of the refused response. The other model then takes over.

Its response opens with a `fallback` block, and its `content` belongs in the same `assistant` message, not a new one. The other model sees refused text only if a tool result comes after that text, and it starts any other text again after the `fallback` block. The tool removes the earlier copy from its display but keeps it in `messages`.